A stream that breaks before Claude has completed anything is normally recovered in Claude Code by sending the same request again without streaming. Where that fallback is disabled, the kind of break decides the error that ends the turn. A damaged event gives `API Error: Stream event unreadable` or the parser's raw error, a duplicated event gives `API Error: Content block already closed`, and a dropped event gives `API Error: Content block not found`. The variable that disables the fallback is `CLAUDE_CODE_DISABLE_NONSTREAMING_FALLBACK`.